Strict tool use on Claude Platform means setting `strict: true` on tools. It runs on the same grammar pipeline as structured outputs, the feature that makes a response follow a JSON schema, and the same qualified zero data retention (ZDR) terms cover it. Prompts and Claude's outputs are not stored, while the JSON schema alone is cached for up to 24 hours since last use. Covered Models are subject to restrictions.